**Q: Our connector user counts in the Claude Enterprise Analytics API dropped in November 2026. Do we have to live with that?**

Probably not entirely. The session counting change announced November 20, 2026 for Chat and Cowork unified could lower `individual_auth_distinct_user_count` and `managed_auth_distinct_user_count` in Get Connector Usage, because some users of affected chats were left out. A fix announced November 23, 2026 includes most of those users for most organizations. It applies to data for November 19, 2026 (UTC) and later, so counts you already pulled for those days can change. Earlier days are not recounted.

Separately, other counts from the connector, skill, and plugin usage endpoints can be higher or lower because of the session change.